When auditing the headers in a Claude Opus 4.5 codebase ahead of a switch to Claude Opus 5.6, expect to remove two beta headers outright and convert a third into a tool setting. The conversion keeps fine-grained streaming for the user-defined tools that need it: each such tool gets `eager_input_streaming: true`, and `fine-grained-tool-streaming-2025-05-14` goes away. The outright removals from the Messages API requests are `interleaved-thinking-2025-05-14` and `effort-2025-11-24`.